A paraplanner is told that one choice decides where certain numbers in a review document come from, and she wants the exact list. In the `/pre-meeting` skill of Anthropic's Claude for Financial Advisors plugin, these are the figures shared between the custodian and the portfolio platform, taken from whichever the advisor names as book of record. They include total account value, market value of securities, and cash and cash investments, per account and in total, with the as-of date. Top holdings by market value are shared, with any flag that a price is stale or unavailable. So is unrealized gain/loss per account and for each position with an unrealized loss, along with realized gain/loss for the review window, split into short- and long-term. Completed deposits, withdrawals and distributions in the window finish the list, with large ones called out.